**I see two Xero entries: my own, which works, and `small-business:xero`, which is unauthorized. Does Claude still use my live one for the close instead of asking for exports?**

Yes, that is what the month-end-prep skill in Anthropic's Small Business plugin tells Claude to do. Its fallback for "Xero not connected or not authorised" applies only when no Xero entry works. An unauthorized `small-business:xero` sitting beside your own live Xero connection counts as connected, so Claude is told to call your entry instead. The governing rule is "One connector, two registrations" in the plugin's `shared/connector-neutrality.md`. Report exports are requested only if neither entry can be used.